**Surely a wrong drawing revision gets caught quickly once the supplier starts looking at it? Why make such a fuss?**

The `supplier-quote-request` skill in Claude for Manufacturing argues the opposite: the trouble is that nothing goes wrong for months. It calls sending a supplier the wrong revision "the classic and expensive error this skill exists to prevent." The supplier quotes the drawing they were sent, wins the business, tools up and ships parts. Those parts are correct against the supplier's print and wrong against the buyer's. By the skill's account, a lucky plant discovers the problem at first article, and an unlucky one discovers it at the customer. That delayed cost is why the skill does not treat a mismatch as a data-quality nicety and blocks on it instead.